Claude usage credits, which Pro, Max, and Ultra subscribers buy for use beyond plan limits, are normally non-refundable, but credits bought directly from Anthropic are refunded in four situations: the user upgrades to Team in place, moves the personal account to an organization, or closes it using the Start fresh option, or the account closes at a domain claim deadline. Credits already used are never refunded.